**Sharing one request template between live calls and batches in Go**

*Our Go template for Claude sets `ServerTimeoutMinutes` along with Resumable Messages. I assume a batch honors it, or at least stops each request at the default?*

Both assumptions are off. A Message Batch request that enables Resumable Messages (beta) can't set `server_timeout_minutes`, which is `ServerTimeoutMinutes` in Go and C# and `serverTimeoutMinutes` in Java and PHP. Strip it from the batch version of your template. The default server timeout isn't a firm stopping point either, because a batch request might keep running when it reaches it. If the request does pause, no special handling is needed: find `StopDetails.Resumption` with type `available` on the `succeeded` result and send its `Token` back in a new batch.